**Q: One of my Windows users came back from lunch and Claude Desktop had closed by itself. Was that a crash?**

It may have been an automatic update installing. After Claude Desktop downloads an update, it restarts itself to install it once 10 minutes have passed with no Claude window in use and no task running. It also holds off while an export or import that someone started is still running. What follows the restart depends on the platform. On macOS, Claude Desktop reopens by itself. On Windows, it may stay closed until someone opens it, which matches what your user saw. A lunch break easily covers the 10 minutes, so the user can simply open the app again.